**Isn't Claude Code in the desktop app limited to the files in my project folder?**

No, a session in the Claude Desktop Code tab can reach further than that in three ways. First, you can connect external tools, with GitHub, Slack, and Linear among them. Second, you can let Claude open apps and control your screen. Third, Claude can deal with your other sessions, meaning the other conversations listed in the sidebar: if you let it, Claude can check on them, send them messages, or archive them. That last ability is relevant when you run several sessions in parallel.